Expense and margin figures should come from adding up the rows of a QuickBooks profit and loss report, not from the report's summary. The issue is catalogued as Trap 2 in `../../shared/quickbooks-report-traps.md`, a shared file in Anthropic's Small Business plugin. The growth-pulse skill, which builds a one-page report on sales and marketing performance for small business owners, cites that trap in its list of things Claude must not do.